**Q: So I'd love to leave Claude Code running on my desktop and drive it from the Claude app while I'm away from my desk. Is there a command for that?**

Start a Remote Control server with `claude remote-control`, or its short alias `claude rc`. Remote Control lets you operate Claude Code from claude.ai or the Claude app:

```bash
claude remote-control --name "My Project"
```

This command runs in server mode, which means there's no local interactive session in that terminal. Stopping the server doesn't strand your work, because you can bring back the sessions it was serving afterward.